The region and workspace options of the Claude Platform on AWS SDK client (beta) override `AWS_REGION` and `ANTHROPIC_AWS_WORKSPACE_ID` when they are set at client creation. Their names vary by language:

- Python: `aws_region`, `workspace_id`
- TypeScript and PHP: `awsRegion`, `workspaceId`
- Go: `AWSRegion`, `WorkspaceID`
- Java: `.region()`, `.workspaceId()`
- Rust: `.region()`, `.workspace_id()`
- C#: `AwsClientOptions.AwsRegion`, `AwsClientOptions.WorkspaceId`

A client that finds no workspace ID fails with an error, and so does one that needs a region and finds none.